**Clean up**, the closing step of the test for sign-up from your connector (signing in with Claude beta), consists of three actions. Take the connector out of Claude, delete the account that the test created in your product, and log out. It comes after you have checked sign-up, signing back in, and signing in from your own login page.